A freelance designer has two clients this week: a loud music club and a quiet pottery workshop. She wonders whether a rule of keeping words to a minimum forces tiny lettering on both.

It does not in the canvas-design skill from Anthropic's anthropics/skills repository. The skill tells Claude that text is always minimal and visual-first, but that context should guide whether this means "whisper-quiet labels or bold typographic gestures." Its own example is close to her week: "A punk venue poster might have larger, more aggressive type than a minimalist ceramics studio identity."

Some guidance applies across contexts. Most of the time, the skill says, the font should be thin, and all use of fonts must be design-forward and prioritize visual communication. The amount of text stays small for both clients, while its scale can differ.